**Worked example: reviewing a small interview study**

Suppose a product manager pastes notes from a handful of user interviews, along with some usage data, and runs the synthesize-research skill from Anthropic's product-management plugin, which lives in the anthropics/knowledge-work-plugins repository on GitHub. The scenario is hypothetical; the rules applied to it are the skill's.

Several interviewees say they rely on a reporting feature every week, yet the usage data shows they seldom open it. The skill has Claude separate what users say from what they do, and it rates behavioral data as stronger than stated preferences. The synthesis would therefore record both and give more weight to the usage pattern.

Some participants describe the setup as easy while others describe it as confusing. Under the skill, such a contradiction is something to examine rather than a nuisance to remove, because conflicting data often exposes distinct user segments, that is, different groups of users within the sample.

A complaint about exports appears in just 2 interviews. The skill requires explicit confidence levels and states that a finding with that little support is a hypothesis, not a conclusion, so the write-up would label it as one.

To illustrate these points, the synthesis draws on participants' own words. The skill regards quotes as powerful evidence and wants them used generously, credited by participant type and not by name. A quote in this study would carry a label such as "new user" in place of the speaker's name.